Ingrid keeps a dozen aliases and helper functions in her PowerShell profile on her Windows laptop. They work in her own terminal, but when Claude Code tries one of her shortcuts, the command isn't recognized.

The cause is a known limitation. The PowerShell tool in Claude Code, which lets Claude run PowerShell commands natively, is in preview, and during the preview it does not load PowerShell profiles. Whatever Ingrid defines only in her profile is missing from the commands Claude runs, so she should ask for the full command instead of the shortcut.

A second preview limitation also applies to her machine: sandboxing is not supported for the PowerShell tool on Windows. She should not count on a sandbox to contain the PowerShell commands that Claude runs there.